The Run phase is the production phase of Anthropic's openshell-policy quickstart, in which a blocked agent stays blocked and says so. It uses the same dispatcher, prover and collector as the quickstart's demo, with one setting:

```yaml
proposals: false
```

The README states that no demo walks through the Run phase yet.